**Where server-side fallback for Claude Fable 5 is available**

Server-side fallback, the beta feature in which the API itself retries a classifier-blocked Claude Fable 5 request on another model, works on the native Claude API and on Claude Platform on AWS. It is not currently offered on Amazon Bedrock, Vertex AI, Microsoft Foundry or the Message Batches API. For those, the Anthropic SDKs for Python, TypeScript, Go, Java and C# include a refusal-fallback middleware, which also suits any application that wants the fallback logic in its client.